**Q: My Python tool runner loop has an output format set, and it died with `pydantic.ValidationError`. Could a schema enforcement failure cause that, and did my tools fire?**

Yes, it could. With an output format, the Claude SDK's tool runner can raise the same error as `client.messages.parse()` when a response stops with `schema_enforcement_failed`. That error is `pydantic.ValidationError` in Python and `AnthropicError` in TypeScript, so wrap the loop to catch it. The stop reason appears on models later than Claude 5.5 when output doesn't match its schema.

As for your tools, some calls can stay in such a response, but the Python and TypeScript tool runner doesn't run them. That rule has some exceptions, so don't treat it as absolute. Server tools might have run already.